**Timeline of an Intuition Pumps session**

The Intuition Pumps for Scientific Problem Ideation skill in Anthropic's bio-research plugin lays out an ordered workflow for Claude to follow with a scientist who is choosing a research problem.

**Start.** When the user is ready, Claude is told to begin with the Phase 1 questions, which cover research area, interests, strengths, constraints and a rating of the current idea. The key message at this point is that extra time spent on problem choice is the highest-leverage activity in science. The skill adds that a well-chosen problem executed reasonably well will have more impact than a mediocre problem executed brilliantly.

**Phase 2.** Claude guides the user through relevant intuition pumps, the systematic prompts that generate ideas.

**Phase 3.** The ideas are evaluated critically against common traps. Two of the skill's principles address this kind of judgment. "Reversal of Polarity" replaces reverence for an idea with skepticism and calls for finding flaws before falling in love with it. "Comparison Shopping" calls for developing several ideas in parallel, since comparing them improves decision-making.

**Phase 4.** Claude should use PubMed to assess the problem and the competition.

**Phase 5 and output.** The idea is refined, and Claude produces a 2-page Problem Ideation Document. On Page 2, the Literature Context entry names 3-5 key papers that inform or relate to the work, grades competition as low, medium or high, and describes the user's edge or advantage.